Detail broken out by product and by region, written over 2,000-3,000 words, is what the final equity research report must provide under the heading Projection Assumptions. Specific Bull/Base/Bear parameters, covered in 1,500-2,000 words, belong under Scenario Analysis. Both length requirements are set by Anthropic's initiating-coverage skill in its last step, Task 5, where the DOCX report is written and assembled.